# The submissions dashboard for Claude directory connectors

An organization that submits a connector to the Claude directory receives a submissions dashboard in the developer portal, at claude.ai/directory/manage. It is meant for connector authors who have already made a submission, and it serves three purposes: following a submission through review, watching the health and usage of a published server, and editing the listing.

## Scope

The dashboard deals with remote MCP servers that are listed in the directory. Each organization sees its own submissions and no one else's. Two kinds of integration never show up there: custom connectors, and local servers packaged as desktop extensions.

## Access

No separate permission exists for the dashboard. The plan and role requirements for submitting to the directory are also the requirements for using it. A person who meets them can view submissions, read metrics, read reviewer feedback, and edit and submit listings, all under that one level of access.

## What appears after publication

Monitoring begins once a server is published. From then on, the server's **Overview** and **Usage** tabs in the developer portal present five kinds of information:

- a health badge
- topline usage numbers
- an error breakdown
- usage by product
- usage by tool

These metrics are in beta. An author whose remote MCP server is still in review uses the dashboard mainly for status and feedback, while the author of a live server also uses the two tabs to see how Claude users are reaching it and how reliably it responds.